Dagny is tidying the `~/.zshrc` she has carried across three laptops. Among the exports sits a line she can no longer explain, left from a time when she was tuning Claude Code for speed, and she wants to know whether it is worth keeping.

The line sets `CLAUDE_CODE_ENABLE_OPUS_4_7_FAST_MODE`, an environment variable that Claude Code dropped. It was removed in v2.1.142, the release in which the default for fast mode moved from Opus 4.6 to Opus 4.7. Since Dagny runs a Claude Code version later than v2.1.142, the variable is no longer part of her installation, and she can delete the export. Had it lived under the `env` key of a `settings.json` file, deleting it there would take effect the next time she launched `claude`.